**Q: New to this. Could someone show me a plain curl command for pulling up one plugin from our Claude Enterprise organization?**

Here is a Get Plugin request against the Claude API's Plugins API:

```bash
curl https://api.anthropic.com/v1/organizations/plugins/$PLUGIN_ID \
    -H 'anthropic-version: 2026-10-21' \
    -H "Authorization: Bearer $ANTHROPIC_API_KEY"
```

Set `PLUGIN_ID` to the plugin's ID, which starts with `plugin_`. `ANTHROPIC_API_KEY` goes in as a bearer token and must be an Admin API key with `read:plugins` or `read:org_audit`, or a Compliance Access Key with `read:compliance_org_data` (accepted only while the Compliance API is enabled). Keep the `anthropic-version` header, because this request omits the optional beta header. A key with no organization of its own must also add the `organization_id` query parameter.